# Sub-question decomposition in LlamaIndex

Some questions cannot be answered from one document. A comparison of two companies needs figures from both companies' filings. LlamaIndex's `SubQuestionQueryEngine` handles this kind of query by splitting it into simpler sub-questions and producing an answer from them. The Claude Cookbook recipe "SubQuestionQueryEngine" (published March 1, 2024) demonstrates it in Python with Claude as the LLM, configured as Claude Opus 5.5 (`claude-opus-5-5`).

The engine receives its sources as tools. A tool here is an existing query engine wrapped in `QueryEngineTool`, together with a `ToolMetadata` object that gives it a name and a description. Both classes live in `llama_index.core.tools`. Below, `lyft_engine` and `uber_engine` are query engines over each company's 2021 10-K SEC filing.

```python
from llama_index.core.query_engine import SubQuestionQueryEngine
from llama_index.core.tools import QueryEngineTool, ToolMetadata

query_engine_tools = [
    QueryEngineTool(
        query_engine=lyft_engine,
        metadata=ToolMetadata(
            name="lyft_10k", description="Provides information about Lyft financials for year 2021"
        ),
    ),
    QueryEngineTool(
        query_engine=uber_engine,
        metadata=ToolMetadata(
            name="uber_10k", description="Provides information about Uber financials for year 2021"
        ),
    ),
]

sub_question_query_engine = SubQuestionQueryEngine.from_defaults(
    query_engine_tools=query_engine_tools
)
```

The `from_defaults` call takes the whole list of tools through its `query_engine_tools` argument.

The recipe's logged run shows what decomposition looks like. Asked to "Compare revenue growth of Uber and Lyft from 2020 to 2021", the engine generated 4 sub-questions, each labeled with a tool name:

```
[uber_10k] Q: What was Uber's revenue in 2020?
[uber_10k] Q: What was Uber's revenue in 2021?
[lyft_10k] Q: What was Lyft's revenue in 2020?
[lyft_10k] Q: What was Lyft's revenue in 2021?
```

Each of the four received its own answer in the log.